**All working tokens rejected, and retries change nothing**

Picture a refresh job in which every customer with a working refresh token suddenly gets `unauthorized_client`, and repeated attempts give the same answer. In Linked billing, offered through the Claude Platform OAuth beta, that error normally revokes nothing and clears after you fix a cause such as a missing default workspace. One cause is different, because no resend can get past it. Check whether someone changed or archived the app's operator service account.